**`platform_app_attest_authentication`, `platform_api_key_created`, `platform_api_key_updated`**

These three activity types in Anthropic's Compliance API feed (`GET /v1/compliance/activities`) relate to API credentials. `platform_app_attest_authentication` records that an attested mobile device attempted to exchange an Apple App Attest assertion for Anthropic API credentials. `platform_api_key_created` records that an API key was created, and `platform_api_key_updated` records that one was updated. Any of them can be passed to the `activity_types[]` filter.